`PreviousMessageID: param.Null[string]()` is the first-turn form of prompt cache diagnostics in the Claude Go SDK. `param` refers to the SDK's `.../v2/packages/param` package. The null has to be explicit because a bare `anthropic.DiagnosticsParam{}` sends nothing, while `Diagnostics` is meant to be sent to the Claude API on every turn of the conversation.

```go
Diagnostics: anthropic.DiagnosticsParam{PreviousMessageID: param.Null[string]()}, // first turn
```